**Getting a Claude skill to other people depends on the plan**

Outside Team and Enterprise plans, everyone who wants a custom skill (a package that teaches Claude specific workflows) uploads it to their own account. Team and Enterprise organizations have more routes. A member can pass a skill to colleagues once an owner has enabled sharing, and can hand it to the whole organization once an owner has switched on publishing. An owner who wants every user to have a skill does that in organization settings, which is called provisioning.